**Things (AppleScript)** is a Claude Desktop Extension listed among the plugins in the Claude marketplace. It integrates Claude Desktop with Things, a personal task manager, and it makes that connection through AppleScript automation. The listing's one-line description reads "Claude Desktop Extension for Things, the award-winning personal task manager"; "award-winning" is the listing's own description of the Things app.